"XML parsing error: mismatched tag" is an error message logged during the recorded end-to-end evaluation run in the Claude Cookbook guide "Retrieval augmented generation", published July 2, 2024. It appeared on one question of the 100-question run, next to the progress line for question 70. The error did not halt the run, which went on to the remaining questions. The logged line read:

```
ERROR:root:XML parsing error: mismatched tag: line 3, column 601
```